**Q: We have a long subagent prompt that mixes procedures, policy rules and tone guidance. How does the single-agent-loop-kit split it up during a fold?**

A: Anthropic's single-agent-loop-kit goes through the prompt line by line when folding a subagent into the main agent, and sends each line to one of five places.

- Procedure and domain knowledge go to the skill body.
- Hard limits, such as policy checks, approval rules and "never do X unless Y", go into the tool, where they are enforced.
- Facts and reference material go to a reference file inside the skill, or to a lookup tool if they are large or change often.
- Persona, tone and greetings are deleted, because the main system prompt owns the voice.
- Instructions written for an older model, such as shouting, "think step by step" and reminders to use tools, are deleted.